**How to prepare a laptop to call Claude Models on Google Cloud (Anthropic managed) from Python or TypeScript**

Start by confirming the prerequisites. You need a Google Cloud project with an active subscription and an Anthropic organization that has finished setup. The identity making calls needs the IAM role `roles/claude.user` on that project and Application Default Credentials. You also need the project ID and a workspace ID, and local development calls for an installed gcloud CLI.

1. See which project gcloud currently uses.

```bash
gcloud config get-value project
```

2. Grant the role to your own Google account. Substitute your project ID and your account's email address. The command requires permission to change the project's IAM policy.

```bash
gcloud projects add-iam-policy-binding my-project-id \
  --member="user:you@example.com" \
  --role="roles/claude.user"
```

3. Look up the workspace ID, which identifies the workspace your requests use. Open the Claude Console, go to **Settings > Workspaces**, and copy the value that begins with `wrkspc_`. If the Claude Console doesn't open for you, ask a colleague who can open it to send the ID.

4. Export both values. The SDK client and the `ant` CLI read them from the environment.

```bash
export ANTHROPIC_GOOGLE_CLOUD_PROJECT="my-project-id"
export ANTHROPIC_GOOGLE_CLOUD_WORKSPACE_ID="wrkspc_01AbCdEf23GhIj"
```

5. Install the package that provides the SDK client, `AnthropicGoogleCloud`, which is in beta. For Python:

```bash
pip install -U "anthropic[google_cloud]"
```

For TypeScript:

```bash
npm install @anthropic-ai/google-cloud-sdk
```

Python gets the client through the `google_cloud` extra of the `anthropic` package, while TypeScript gets it from a dedicated package.